# Worked example: cost per person on Google Cloud (Anthropic managed)

An administrator wants cost from September 1, 2026 onward, listed by identity. The tool is Get Cost By Dimension, a beta analytics endpoint that is unavailable to organizations with HIPAA readiness enabled.

**The request.** On Google Cloud (Anthropic managed), the URL lives under `claude.googleapis.com` and includes the project. Authentication uses a gcloud application-default access token as the bearer token. Adding `group_by[]=actor` breaks the values out per identity.

```bash
curl -G https://claude.googleapis.com/v1/projects/$ANTHROPIC_GOOGLE_CLOUD_PROJECT/locations/global/claudeOrganization/invoke/v1/organizations/analytics/cost \
    -H 'anthropic-version: 2026-10-21' \
    -H 'anthropic-beta: analytics-usage-cost-2026-08-24' \
    -H "Authorization: Bearer $(gcloud auth application-default print-access-token)" \
    -d 'starting_at=2026-09-01T00:00:00Z' \
    -d 'group_by[]=actor' > cost.json
```

**Who spent it.** Anthropic's example response shows the shape of `group.actor` for a user: `type` is `"user_actor"`, `user_id` is a `user_...` tagged ID, and `name`, `email_address` and `deleted` describe the account.

**How much.** The example row's `cost` is `{"amount": "41280.000000", "currency": "USD", "list_amount": "51600.000000", "requests": 128}`. The two amounts arrive as decimal strings, so Python code should convert them before doing arithmetic. The request count is already numeric.

```python
import json
from decimal import Decimal

body = json.load(open("cost.json"))
for row in body["data"]:
    actor = row["group"]["actor"]
    if actor and actor["type"] == "user_actor":
        cost = row["cost"]
        print(actor["user_id"], actor["name"],
              Decimal(cost["amount"]), Decimal(cost["list_amount"]),
              cost["requests"])
```

Applied to the example row, this prints `user_01WxYzAbCdEfGhJkMnPqRsTu Jane Doe 41280.000000 51600.000000 128`.

**If the call fails.** Check the status before parsing rows. With HTTP 400, the body's `error.details.error_code` may be `cmek_key_disabled`, and the Claude API's general HTTP errors are also possible.